"Self-hosted sandboxes" names the narrower of two self-hosting options in Claude Managed Agents. These sandboxes sit on your own infrastructure and run the agent's tool calls, and Claude itself still runs on Anthropic's side. The broader option is called Self-hosted Claude Managed Agents. Under it the whole Managed Agents service is yours to host, which means four components: the API, the agent loop, the storage and the sandboxes. The two names are close, so check the scope before choosing: one covers tool execution, and the other covers the entire service.